**`memory_versions.list` in Claude Managed Agents (Python)**

`client.beta.memory_stores.memory_versions.list()` returns the version history of a memory store, newest first. Memory stores are the beta Claude Managed Agents feature that carries information across sessions, and a version is the immutable record created by each change to a memory. Passing `memory_id` narrows the history to one memory. Every listed version has an `id` and an `operation`.

```python
versions = client.beta.memory_stores.memory_versions.list(
    store.id,
    memory_id=mem.id,
)
for version in versions:
    print(f"{version.id}: {version.operation}")
```

Here `client` is the Python SDK client, `store` is the memory store, and `mem` is the memory being audited.